Taking at least 80% of study intervention for 80% of the days within the maintenance period is the example compliance rule given in 9.3 Populations for Analyses of FDA-Clinical-Protocol-Template.md, from Anthropic's clinical-trial-protocol skill in anthropics/healthcare. The aim is to pick, from the full analysis or Intention-to-Treat (ITT) set, participants compliant enough that their data would be likely to represent the intervention's effects under the underlying scientific model. That subset is named the Per-Protocol Analysis Dataset.